A museum's digital team has built a visitor site in `acme/web`, and a developer drafts a Python request naming only that repository, expecting it to join what Claude can already change from Slack.

That request would strip the other entries. Updating the repositories of a Claude Tag Bundle, which gives Claude GitHub access wherever it is attached in Slack, removes anything left out of a list that is sent. An addition must carry every current entry plus the new one. If the write access list now holds `acme-labs/*` and `acme/api`, the call is:

```python
client = anthropic.Anthropic()

result = client.beta.organization.claude_tag.bundles.repositories.update(
    "capp_011CZkZjLP1cWxj5EtMmdgbq",
    repositories=["acme-labs/*", "acme/api", "acme/web"],
)
```

The read-only list isn't sent, so it doesn't change. The key needs the `write:claude_tag` scope. The Claude Tag API is in beta and limited to Claude Enterprise organizations.